A QA engineer is setting up automated checks on a build machine that has no API key. He assumes that any test of an agent built on Claude has to call the real service.

The `commerce_common` package in Anthropic's anthropics/commerce-agents repository, which underlies its shopping agent and merchant agent, includes a module for this case. `testing.py` provides scripted stand-ins for the streaming and `create` client calls, plus a spy memory store. Their purpose is credential-free tests: the stand-ins take the place of the client calls, so a test built on them does not require credentials.

The package's own tests run with one command:

```bash
pytest commerce-common/tests
```

He adds that command to the build, and he reads `testing.py` before writing new tests so that he can reuse the stand-ins and the spy memory store.